On Monday a data engineer submitted his Claude plugin for his organization's library. On Tuesday he spotted a typo in one of its instructions and fixed it, assuming the Owner reviewing the plugin would see the corrected text.

The reviewer won't see it. Under the **Requires review** option of the **Publishing** setting, which an Owner chooses for a Claude Team or Enterprise organization, the version a member submits is frozen. Edits made afterward aren't part of the request, so the Owner approves or denies Monday's version.

While the submission is waiting, he can withdraw it from the plugin's own page. If Monday's version is approved and published instead, his Tuesday fix reaches the organization only when he publishes again with **Publish to org**.